**The smaller tags in the Zoom plugin's Team Chat API inventory**

The Zoom plugin's Team Chat reference (`references/team-chat.md` in anthropics/knowledge-work-plugins) groups Zoom Team Chat API endpoints under tags. Its smaller tags, with their operation counts, are IM Groups (8), Chat Channel Mention Group (7), Chat Migration (7), Legal Hold (6), Chat Files (4), Chat Emoji (3), Chat Reminder (3), Contacts (3), Chat Sessions (2), Reports (2), IM Chat (1) and Invitations (1).